**I'm writing a parser for the tags response. What does the JSON from Get Project Tags look like?**

The Claude Admin API's Get Project Tags endpoint (`GET /v1/organizations/apps/projects/{claude_project_id}/tags`, in beta for eligible Claude Enterprise organizations) returns a `BetaProjectTags` object with three fields:

- `type` is the object type and is always `"project_tags"`.
- `claude_project_id` is the project's ID, which you should handle as an opaque string.
- `tags` is a map of strings containing the project's tags.

A `200` response has this shape:

```json
{
  "claude_project_id": "claude_project_id",
  "tags": {
    "foo": "string"
  },
  "type": "project_tags"
}
```

Model `tags` as a string-valued dictionary in your parser. It is an object, not an array, and it is empty when the project has no tags.